**What does GitHub Actions look like as a federation issuer?**

We use GitHub Actions, and I learn best from concrete values. Is there an example of it in the Claude API?

**Answer:** There is. The example response for the beta Get Federation Issuer endpoint shows GitHub Actions registered as a federation issuer, meaning an external OIDC identity provider that the organization trusts. The relevant fields are:

```json
"name": "github-actions",
"issuer_url": "https://token.actions.githubusercontent.com"
```

Keep in mind that `issuer_url` must match the JWT `iss` claim exactly. Retrieve an issuer with `GET /v1/organizations/federation_issuers/{federation_issuer_id}` and an OAuth access token with the `org:admin` scope; Admin API keys are not accepted.